**Is Claude Tag in Slack still a beta? And can we let it look at a GitHub repo without letting it change anything?**

Claude Tag in Slack left beta with Claude Code 2.1.345, whose changelog lists it as generally available on Team and Enterprise plans. The view-only access you want arrived a little earlier. Claude Code 2.1.341 added a read-only level for github.com repositories in Claude Tag's admin settings. When a repository is set to that level, Claude can read it from Slack, but it can't push to it or comment on it.